**Q: Claude Code's MCP credentials error tells me to unlock my Mac's keychain. Should I just run the unlock command?**

Check first. When `Couldn't read the stored credentials for MCP server "<name>"` asks for an unlock, run `claude doctor` in the shell session you run Claude Code from and look for a keychain warning.

If a `macOS Keychain is not writable` warning suggests `security unlock-keychain`, or your shell has no `claude` command, run this in that same shell session:

```bash
security unlock-keychain ~/Library/Keychains/login.keychain-db
```

Skip the command in two cases. When the warning says `Unlocking the Keychain won't help`, follow the fix given in the warning instead. When the report lists no keychain warning, no unlock is called for. Afterward, try again where you saw the message.